**Fast mode with the `foundry` provider**

On `foundry`, the Microsoft Foundry inference provider for self-hosted Claude Managed Agents, fast mode comes as a separate model, such as `claude-opus-5-5-fast` for Claude Opus 5.5. All requests sent to that model run in fast mode, at a cost above the standard price. Do not set `fast_supported` on the standard `claude-opus-5-5` model with this provider. Doing so causes every turn to fail for agents that request fast mode.